Hannah's script lets Claude search a museum's catalog to answer visitor questions. A vague question can lead to search after search, so she has been counting rounds in a variable of her own and bailing out when the count gets high.

The beta tool runner in the Anthropic TypeScript SDK has a parameter for this. `max_iterations`, an optional number passed to `toolRunner()`, sets the maximum number of tool execution iterations. By default there is no limit, so a runner created without it has no cap on rounds, and Hannah must choose a number herself. In the code, `anthropic` is the client and `searchCatalogTool` is her search tool.

```ts
const runner = anthropic.beta.messages.toolRunner({
  model: 'claude-sonnet-5-6',
  max_tokens: 1000,
  max_iterations: 5,
  messages: [{ role: 'user', content: 'Which rooms show Bronze Age pottery?' }],
  tools: [searchCatalogTool],
});
```